A team that can't realistically track the full subject of each Claude Tag agent still has to keep other organizations' identity tokens out of its Federated agent access connections. The least it can do is match on the organization: demand that the `sub` claim start with its **Subject prefix** through the trailing `/agent/`, or pin the pair `iss` and `tenant`. The trade-off is breadth, because any agent in the organization passes, including ones belonging to channels that don't exist yet. This organization-level form is the minimum; pinning exact subjects is stronger.